The tech-debt skill of Anthropic's Engineering plugin divides technical debt into six types: code debt, architecture debt, test debt, dependency debt, documentation debt and infrastructure debt. It presents them in a table with three columns, Type, Examples and Risk, so every category comes with sample problems and the consequence they carry. Test debt, for instance, lists flaky tests among its examples and shipped regressions as its risk.